**Q: If I ask Claude to summarize a few emails from my Hotmail inbox, does that mail move over to Claude, or does nothing stick around afterward?**

Neither is quite right. With a personal Microsoft account connected through Claude's Microsoft 365 connector (offered on Free, Pro, Max, and Ultra plans), your original email and files stay in your Microsoft account. However, the content that Claude retrieves to write the summary becomes part of your chat. In stored chats, tool call results, meaning what the connector's tools return to Claude, are retained. So the messages remain in your Hotmail inbox, while the retrieved content also lives in that conversation.